**Generated types, hand-written lists and tripwires in the Anthropic SDK for Rust**

Most of the anthropics/anthropic-sdk-rust repository is generated from an OpenAPI spec, with hand-written code on top. A hand-written list of generated fields, variants or names can therefore fall behind when the spec changes. The repository's `CLAUDE.md` addresses this mainly by avoiding such lists.

Contributors are told to prefer a generated type to a hand-written copy of it, and to use generated constants in place of string literals where the language generates them. The file also favors code that passes through whatever it doesn't handle, because such code needs no complete list at all.

When a list does exist, it may need a *tripwire test*. This kind of test asserts no behavior. It compares the hand-written list with the generated type that the list was derived from, and it fails when the spec changes one without the other. Its failure message or comment names the hand-written code to update. A tripwire is required only where a missed member would cause a bug, such as a new field being dropped quietly. The compiler or type checker can serve as the tripwire too, so a list that it already checks against the generated type needs no test. The file calls tripwires a stopgap: the goal is for the generator to emit anything that depends on generated output, and each tripwire goes away once it does.

The same file says that type safety comes first. Going around the type system is occasionally necessary, but it usually signals that something should be restructured. Checkers are treated in a similar way and should rarely be silenced. A suppression usually means that the code is doing something wrong, so the code or its types get fixed first. A suppression that stays names its rule and has an obvious reason.